**Three assumptions that fail with one Claude thinking request**

Take this call, written with the Anthropic Python SDK. It streams a Claude Opus 5.6 response with adaptive thinking and a summarized view of the reasoning.

```python
import anthropic

client = anthropic.Anthropic()

with client.messages.stream(
    model="claude-opus-5-6",
    max_tokens=20000,
    thinking={"type": "adaptive", "display": "summarized"},
    messages=[
        {
            "role": "user",
            "content": "Plan a no-downtime move of a 2 TB orders table.",
        }
    ],
) as stream:
    for event in stream:
        print(event.type)
```

**"I asked for thinking, so a thinking block is guaranteed."** It is not. Adaptive thinking leaves the choice to Claude, and some responses carry no thinking block. What does hold is the ordering: if a thinking block exists, it precedes the text.

**"The summary will trickle in while Claude reasons."** On Claude Opus 5.6 and Claude Sonnet 5.6, the summary is sent after the reasoning is over. Plan for a pause ahead of it. Receiving `thinking_delta` events in that pause does not mean text is available, since those events are empty.

**"The answer follows directly on the summary text."** Other events sit in between. In a shortened sample response to this request, `message_start` is followed by a `content_block_start` of type `thinking` at index 0, then a `thinking_delta`, then a `signature_delta`, and then `content_block_stop`. The signature lets the API verify the block's integrity. After that, a `content_block_start` of type `text` opens index 1, a `text_delta` fills it, and another `content_block_stop` closes it. The stream finishes with `message_delta`, whose `stop_reason` is `end_turn`, and `message_stop`. The two kinds of thinking delta and the text delta all travel inside `content_block_delta` events.